Hunter is a plugin listed in the Claude marketplace at claude.com/marketplace/plugins/hunter. Its listing describes three lookup functions that work directly in Claude. The first is finding professional email addresses and verifying them. The second is searching for contacts by domain. The third is enriching company and person data, meaning adding further details to what is already known about a business or an individual.